**Asking Claude about benefits in plain language**

A user of Anthropic's HR Plugin in Cowork or Claude Code can type "What's our parental leave policy?" as an ordinary question, with no command in front of it. The plugin responds by searching the knowledge base that the user has connected. Questions about policies, benefits and company procedures are handled this way by a skill that triggers on its own, and its name is `employee-handbook`.